A data platform team reaches Claude through Amazon Bedrock. Their internal schema server offers migration checklists, yet Claude Code never lists them, and engineers keep copies in a notes app.

The checklists are MCP skills, served by a Model Context Protocol server. On a cloud provider they stay off until an administrator turns them on. The administrator sets `disableDirectMcpSkills` to `false` in managed settings, in the highest-ranked admin source that reaches cloud provider sessions. If that source already sets the key to `false` for Team or Enterprise members, MCP skills turn on for cloud provider sessions too. Developers need Claude Code v2.1.347 or later with a supported model and session type.

Anthropic doesn't scan these skills, so the administrator should enable them only if the servers that developers add are trusted. Endpoints and compliance requirements need a check first as well.